The Compliance API rate limit is 600 requests per minute, shared by all `/v1/compliance/*` endpoints. It applies to each parent organization, or to each organization in the case of a standalone Claude Console organization (one with no parent). The local session endpoints, which return transcripts of sessions on users' machines, count only against this shared limit. The remote session endpoints have a second request budget on top of it.